Claude Design pairs a conversation with a canvas on which Claude generates a working design, and it also supports design review. Asked for feedback, Claude can review the design for accessibility, contrast ratios, information hierarchy and general usability. The recommended approach is to treat Claude as a design collaborator as well as a generator. Claude Design is on by default on the Free, Pro, Max, Ultra, Team and Enterprise plans.